A developer at an architecture firm pushes a fix to a feature branch and waits for colleagues to receive the corrected plugin in Claude. Nothing arrives, so he wonders whether he needed to raise the version number.

The version number isn't the cause. On Claude Team and Enterprise plans, a GitHub-synced plugin marketplace (the organization's plugin collection, fed from a repository) with automatic sync enabled updates whenever a pull request is merged into the repository's default branch, with or without a plugin version bump. Pushes to any other branch trigger nothing. He should merge his branch through a pull request.

Pushing straight to the default branch also starts a sync, but only after the repository's webhook has been set up. To check this, look at the marketplace: if it still offers "Configure webhook," the webhook isn't in place yet. Clicking "Re-sync" starts a sync manually in either case.